**Archive Agent authentication on Google Cloud (Anthropic managed)**

The Google Cloud (Anthropic managed) example for Archive Agent, the beta endpoint that archives a Managed Agents agent, authenticates with a bearer token printed by `gcloud`. It also sends `Content-Length: 0` plus the version and beta headers.

```bash
curl https://claude.googleapis.com/v1/projects/$ANTHROPIC_GOOGLE_CLOUD_PROJECT/locations/global/workspaces/$ANTHROPIC_GOOGLE_CLOUD_WORKSPACE_ID/invoke/v1/agents/$AGENT_ID/archive \
    -X POST \
    -H 'Content-Length: 0' \
    -H 'anthropic-version: 2026-10-21' \
    -H 'anthropic-beta: managed-agents-2026-04-01' \
    -H "Authorization: Bearer $(gcloud auth application-default print-access-token)"
```